**The `speed` field on a Claude API request**

The `speed` field on a request is how fast mode is set on the Claude API. Fast mode runs the same model, so the price of the added speed is paid in dollars and not in capability. That property ranks it first among the tradeoff latency levers, the group that exchanges dollars, capability or answers for seconds. The others in the group are effort, model choice, thinking off, and limits on the longest task. Fast mode still has to be measured and evaluated on the developer's own workload.